The Verification Portal asks an end customer to log in with an Anthropic account after they open an enrollment link from a Claude-based platform. If they don't already have an account for the Claude Console or claude.ai, they create one at this step. A customer who belongs to more than one organization picks which one to link to the user profile. The portal's login session is its own, separate from the Claude Console and claude.ai.